**Q: Can I put a login or a `?token=` parameter in the Claude Science package mirror URL, and would it then show up in Compliance API activities?**

You can't save such a URL. The Claude Science package mirror settings, for the conda channel and for the Python (pip) package index, do not accept a username or password, a query string or a fragment in the URL. What they store is an HTTPS URL made of the scheme, the host, any non-default port and the path, for example `https://mirror.example.com:8443/conda`.

The Compliance API reports that URL as saved. It appears in `current_value` and `previous_value` of the `claude_science_package_mirror_conda_channel_changed` and `claude_science_package_mirror_pip_index_changed` entries, within the `updates` array of a `ClaudeOrganizationSettingsUpdated` activity. A null value there means that no mirror is set.